Drafting a document and revising it calls for a location where Claude can edit the file directly. Cloud-based files do not all offer the same access: a connector may be read-and-search only, or it may allow certain actions on files. In Claude Cowork, direct editing happens in the working folder, the local folder added from the message box in the desktop app, so that is where documents get built.